The SEC compliance checklist in Anthropic's Claude for Financial Advisors plugin, a snapshot of the rules as of July 2026, sets time periods for advertised performance. For any portfolio or composite other than a private fund, the advertisement must include 1-, 5- and 10-year periods, or the portfolio's life if that is shorter. Each period needs equal prominence, and each must end no earlier than the most recent calendar year-end.